The Claude Code security review GitHub action, which reviews pull requests for vulnerabilities, is set up in three steps. First, navigate to the repository's GitHub Actions settings. Second, follow the step-by-step installation guide at https://github.com/anthropics/claude-code-security-review. Third, configure the action according to the team's security requirements. After installation and configuration, it automatically reviews every pull request when that pull request is opened.